"Composability over specificity" is a Model Context Protocol (MCP) design principle built on the protocol's foundational primitives: resources, tools and prompts. MCP does not add protocol features for use cases that can be constructed from these existing building blocks, which keeps the surface area small and implementations simple. Patterns that emerge are captured in extensions such as MCP Apps and Tasks.